**Which fields can differ between a refused Claude request and its fallback credit retry?**

*Does the retry have to be byte-identical? My serializer reorders keys, and I'd like to raise `max_tokens`.*

Both are fine. With the Claude API's fallback credit beta, a retry on a fallback model redeems the token from a refusal, and the API compares the two requests after parsing them. Key order and whitespace have no effect.

These fields must match, apart from a few specific exceptions for thinking, effort and task budget settings: `system`, `messages`, `tools`, `tool_choice`, `thinking`, `cache_control`, `output_config`, `mcp_servers`, `context_management` and `container`.

You're free to change `model`, `max_tokens`, `stop_sequences`, `stream`, `metadata` and `service_tier`. Raising `max_tokens` or turning off streaming is allowed, while rewording the `system` prompt is a mismatch.